**Managed Agents, dynamic workflows: where do the tokens actually get spent? I can't find it in our application code.**

They're spent by the agents that a workflow run starts. With dynamic workflows in Claude Managed Agents, your agent writes a workflow, and that workflow is what starts the run's agents. So the first question in a cost profile is whether the agent starts workflow runs at all. If it does, read the workflow it wrote before you modify either the agent or your application code. One caution: reading the workflow is itself a paid model call. Treat it as spend, and get it approved the way you would any other paid call made during the cost review.